**Forcing a terminal bell from Claude Code in any terminal**

By default, Claude Code sends a bell character only in Apple Terminal, and only under certain profile settings. To get the bell regardless of terminal or profile when Claude finishes a task or waits on a permission prompt, change the notification channel. The setting is `preferredNotifChannel`, the value is `"terminal_bell"`, and it goes in `~/.claude/settings.json`:

```json
{
  "preferredNotifChannel": "terminal_bell"
}
```

Apple Terminal users who want to hear that bell must also enable **Audible bell**, found under **Settings > Profiles > Advanced**.